**The `models` block for Bedrock in GovCloud**

The `models` block of the Claude apps gateway's `gateway.yaml` is the admin-curated model list. For Amazon Bedrock in AWS GovCloud (US), list there each model you serve, and put its `us-gov.` inference profile in `upstream_model`, keyed by the upstream's name. For an upstream with no `name` field, an entry looks like `bedrock: us-gov.anthropic.claude-sonnet-5`. Then set `auto_include_builtin_models: false` so that only the listed models are exposed.

```yaml
auto_include_builtin_models: false
models:
  - id: <model-id>
    upstream_model:
      bedrock: us-gov.anthropic.claude-sonnet-5
```